**A long support chat and a server that keeps changing**

Nothing obliges a remote Model Context Protocol (MCP) server to hold its tools still, and a change can land at any moment of a long support chat. An application on the Claude API may want turn twenty to run with the tools that turn one had. The MCP connector (beta) handles this by recording what each server lists and letting the developer pin the record. To get tool list pinning, send either `mcp-client-2026-11-21` or `mcp-client-2026-09-15` as the MCP beta header, provided the platform accepts it.